Engineers who want best practices for deploying software engineering (SWE), compliance and claims agents in production will find that subject covered in an on-demand claude.com webinar. The same session teaches how to use Claude Code and the Agent SDK to build agents for financial services (FSI) workflows. Its name is "Claude Code for Financial Services."